**Could a different workspace, or another customer, reference my response ID and get at my prompt text through cache diagnostics?**

There is no prompt text in what gets stored. To explain prompt cache misses, cache diagnostics on the Claude API saves a fingerprint of each request that includes the `diagnostics` object. That fingerprint holds only cryptographic hashes and token-count estimates, never raw prompt content.

It is also bounded in three ways. The fingerprint is scoped to your organization and workspace. It is retained for a limited time, so that the next request can be compared against it. And it is not used for any other purpose. Requests that leave out the `diagnostics` object have no fingerprint stored at all.